**Q: Am I right that in Zoom Component View only the host can mute a particular user's video?**

Yes. `client.muteVideo()`, which mutes or unmutes a user's video and takes a `userId` followed by a boolean, is marked host only in the Component View skill of the partner-built Zoom plugin (anthropics/knowledge-work-plugins). Starting and stopping video in Zoom Meeting SDK Web Component View is handled by two separate methods, `client.startVideo()` and `client.stopVideo()`, which take no arguments in the skill's example and carry no host-only label there. All three calls are awaited:

```javascript
// Start/stop video
await client.startVideo();
await client.stopVideo();

// Mute/unmute user's video (host only)
await client.muteVideo(userId, true);
```